**Q: Managed Agents, Python SDK, async tools enabled. A tool call needs approval. What do I send?**

Send a `user.tool_confirmation` event through `client.beta.sessions.events.send`. Its `tool_use_id` is the ID of the tool-use event whose `evaluated_permission` was `"ask"`, and its `result` is `"allow"` or `"deny"`.

```python
# call is the tool-use event that asked for approval
reply = {"type": "user.tool_confirmation", "tool_use_id": call.id, "result": "allow"}
client.beta.sessions.events.send(session.id, events=[reply])
```

To refuse, put `"deny"` in `result`. In a Claude Managed Agents session created with async tools, where the agent continues working while calls are open, you can send this reply while the session is still `running`, and you can answer waiting calls in any order.